**The higher token counts look like a quirk of Claude Haiku 5.5 to me. If I leave Claude Haiku 4.5 for some other recent Claude model, I avoid the increase, right?**

Not if that model is Claude 4.7 or later. The increase comes from the tokenizer, the part that turns text into tokens, and Claude Haiku 5.5 shares its newer tokenizer with Claude 4.7 and later models. All models that use this tokenizer produce approximately 30 percent more tokens for the same input text than Claude Haiku 4.5 does. How much more you actually see depends on the content. Moving from Claude Haiku 4.5 to any of these models therefore means that your token measurements and token budgets change, and picking a different one from the group doesn't remove the effect.